A risk detection check in self-hosted Claude Managed Agents gives Claude Haiku 5.5 two inputs from your server: the session and the setup of the agent that ran it. The setup is the agent's configuration, such as its instructions, allowed tools, and MCP servers. Claude compares the actions recorded in the transcript with that configuration, then sends its findings back to the server.